**Worked example: one Python script on a laptop, on Cloud Run and with a key file**

A developer wants to run the same script against Claude Models on Google Cloud (Anthropic managed), the Claude API run by Anthropic and reached through a Google Cloud project, in three places without editing it:

```python
from anthropic import AnthropicGoogleCloud

client = AnthropicGoogleCloud()

message = client.messages.create(
    model="claude-sonnet-5-6",
    max_tokens=1024,
    messages=[{"role": "user", "content": "Hello, Claude"}],
)
print(message)
```

The constructor receives no credential. The client looks first for a token provider argument, then for a Google credentials object argument, and finally for Application Default Credentials (ADC), Google's mechanism for finding credentials in the environment. It stops at the first match, which here is ADC. The workspace ID comes from `ANTHROPIC_GOOGLE_CLOUD_WORKSPACE_ID`.

*On the laptop*, the developer signs in and confirms that ADC can produce a token:

```bash
gcloud auth application-default login
gcloud auth application-default print-access-token
```

*On Cloud Run*, no login is needed. The client picks up the service account attached to the workload automatically, as it would on Compute Engine or GKE.

*On a server with a service account key file*, `GOOGLE_APPLICATION_CREDENTIALS` holds the path to the file. That variable belongs to ADC. The client defines no credential variable of its own.

Workload Identity Federation and service account impersonation also work, configured the same way as for any other Google Cloud API.

Suppose the laptop's shell still exports `ANTHROPIC_API_KEY` from earlier work. The script behaves the same, because this SDK client ignores `ANTHROPIC_API_KEY`, `ANTHROPIC_AUTH_TOKEN` and `ANTHROPIC_BASE_URL`.